**Which agent is using the most tokens?**

*No code please, I just have Console access. We have a handful of Claude Managed Agents agents and I'd love to know which is the hungriest. Is agent usage tracked somewhere separate from our normal API numbers?*

It's part of the same numbers. Usage from Managed Agents sessions (a beta feature) counts toward your organization's totals on two Claude Console pages: Usage, at `platform.claude.com/spending/api-usage`, and Cost, at `platform.claude.com/spending/cost`. For the comparison you want, open the Usage page and set **Group by** to **Agent**. The page then shows token usage for each agent, so the heaviest consumer is visible without writing a script.